Whichever provider Terraform installs to manage Claude Platform resources has access to your Anthropic credentials while it runs, so one that comes from an unofficial address could read them. When writing or reviewing the `required_providers` entry for the beta Anthropic Terraform provider, compare the `source` value against the single official address, which is written `source = "anthropics/anthropic"`.